**Q: I want to log failed web searches properly. What error values can show up?**

In the Claude Messages API, a web search error appears inside the response's `web_search_tool_result` block. That block's `content` is then an object with `type: "web_search_tool_result_error"` in place of the array of results. Its `error_code` is one of six strings: `invalid_tool_input`, `unavailable`, `max_uses_exceeded`, `too_many_requests`, `query_too_long` or `request_too_large`.

The error object looks like this:

```json
{"type": "web_search_tool_result_error", "error_code": "max_uses_exceeded"}
```

For a useful log line, record `error_code` together with the `tool_use_id` of the enclosing `web_search_tool_result` block.